**Q: In the Google Merchant Center by Markifact plugin for Claude, I take it the skill called just `google-merchant-center` is the entry point that points me to the more specific ones. Correct?**

That's right. The `google-merchant-center` skill is the starting point for any Google Merchant Center task through Markifact, and it has two uses. The first is picking the Merchant Center account. The second is finding the right Google Merchant Center skill for the job, such as the ones for disapprovals, products, or promotions and shipping. In this plugin those are `google-merchant-center-disapprovals`, `google-merchant-center-products` and `google-merchant-center-promotions-shipping`. If you know what you want done but not which skill handles it, begin with `google-merchant-center`.